Requests signed by an unexpected AWS identity usually call for a look at lookup order. A Claude Platform on AWS client reaches an assumed role or instance metadata last. Ahead of that sits the shared profile, and ahead of the profile sit `AWS_ACCESS_KEY_ID`, `AWS_SECRET_ACCESS_KEY` and `AWS_SESSION_TOKEN` in the environment. Credentials given explicitly as constructor arguments outrank all of them. Leftover environment variables therefore win over a profile or a role. This four-place ordering is the standard AWS precedence chain.